Every other piece of a weather-alert service on AWS gets its access through AWS IAM, yet the function that asks Claude to word storm warnings still depends on a pasted API key. The developer would like the Claude API to trust the identity system that the team already runs.

Workload Identity Federation (WIF) on Claude Platform does this. It authenticates workloads to the Claude API with short-lived OpenID Connect (OIDC) tokens, and those tokens come from an identity provider (IdP) that the organization already operates. AWS IAM qualifies, as do Google Cloud and any standards-compliant OIDC issuer.

To adopt it, the developer configures a service account, a federation issuer and a federation rule in the Claude Console. Federated authentication is only as strong as the upstream provider that signs the token, so the team should keep using the controls its IdP supports, such as conditional access and audit logging.